**Q: Surely prompt caching can't affect answers, so if a timing probe on one Claude API request shows a gain, I'm done?**

You're half done. A single request shape timed with a probe (a small timing test) is the right route for seeing the speed effect of prompt caching, a shorter prompt or a per-call setting. That timing says nothing about quality, though.

No latency change should be treated as safe or unable to change answers until your eval says so, and that includes caching. Run the cached setup through the eval before counting it as a win. Until then, or if the project has no eval, treat the change as a proposal and label the timing "quality not checked".